The skill that Adaeze, a logistics coordinator, picked up from Claude's directory does nearly what she needs, but one step doesn't match how her warehouse labels shipments. She opens it to fix that step and finds she can't change the text.

This is expected. Skills installed from Claude's directory, the unified catalog of skills, connectors, and plugins, are view-only. Adaeze can use them, but she can't edit their contents.

To change how the skill works, she makes her own version in three steps:

1. Download a copy of the skill.
2. Modify the copy so the step matches her labeling.
3. Upload the modified copy as her own skill.

The version she installed from the directory remains view-only.